**Is all the data that Enterprise Frontier Safeguards sends to customer-owned storage treated the same way? I'm drawing an architecture diagram and wanted a single box labeled "EFS data."**

Draw three boxes instead. Enterprise Frontier Safeguards (EFS), which is in beta, can place three categories of data in a bucket in your own cloud account. Sealed Safety Data is prompts, responses, and model reasoning encrypted in Anthropic's format. Transcripts are readable copies of prompts and responses. Safety Correspondence covers Safety Cases, Safety Notices, and your Safety Case Responses.

Two things separate the categories: who can read each one, and what happens when Anthropic can't write to your bucket. Your team can't read Sealed Safety Data, for example, but it can read Transcripts and Safety Correspondence.